**Controlling whether workflow runs wait for a limit reset**

Whether a Claude Code dynamic workflow, a script running many subagents, waits out a claude.ai usage limit depends partly on your settings. Desktop Code tab users have a checkbox on the session-limit card, **Auto-continue when limits reset**, checked by default; clearing it ends pausing for Code tab runs unless managed settings force the underlying setting to `true`. Disabling that setting while agents are waiting makes them fail. It is the same one that lets the session itself wait for a reset: `autoContinueAtUsageLimit`.